**Q: I blocked ClaudeBot in robots.txt on my main domain, so my blog and shop subdomains are covered too, right?**

Don't count on that. Anthropic asks you to add the rule for every subdomain you want to opt out, so your blog and shop each need it as well.

To block an Anthropic bot from an entire website, place the rule in the robots.txt file in the top-level directory. For ClaudeBot, the robot that collects potential training content, it looks like this:

```
User-agent: ClaudeBot
Disallow: /
```

The `User-agent` line names the bot, and `Disallow: /` blocks it from the whole site. This example names ClaudeBot. Anthropic's other two bots are Claude-User and Claude-SearchBot, and disabling either of them may reduce your site's visibility in search.